**Q: Our Claude Code setup has a few hooks and two MCP servers. I'd like one boundary around all of it, including the file tools. What should I use?**

Put the entire Claude Code process inside an isolation layer. Three options give you a single OS boundary around built-in tools, MCP servers, and hooks:

* the sandbox runtime (`@anthropic-ai/sandbox-runtime`, a beta research preview), which needs no Docker
* the dev container
* a custom container

The sandboxed Bash tool by itself won't get you there. It restricts commands one at a time, while your MCP servers and command hooks run as separate, unconstrained processes on the host and tools such as Read and Edit run within the Claude Code process.